**Q: I'm new to evaluating lesson materials. When the k12-teacher-skills rubrics score "Pedagogy", what are they actually looking at?**

Pedagogy criteria, the P bucket in the rubrics of Anthropic's k12-teacher-skills repository, evaluate whether an AI-generated output reflects sound instructional design. They cover six areas: standards alignment, prerequisite and forward connections, an appropriate instructional model, discourse structures, attention to student struggle, and visual or representational choices. The repository's evals README describes them as "the criteria most directly grounded in curriculum research and learning science." Pedagogy is one of four buckets in the P/R/O/M framework, alongside Rigor, Output/Formatting and Model Scaffolding.